# Welcome memo: `ant` habits for a teammate who works in PowerShell

The team manages Claude Managed Agents resources with `ant`, the Anthropic CLI, which exposes Claude API resources as shell subcommands. Managed Agents commands carry the `beta:` prefix. Four points come up in the first week.

Tab completion comes first. `ant` provides it for `zsh`, `bash`, `fish` and `pwsh`:

```sh
ant '@completion' pwsh
```

Type the single quotes. PowerShell reads a bare `@completion` as a variable and drops it, so `ant` never receives the word.

Second, ask `ant` for IDs rather than filtering its output afterwards. The command below prints up to three agent IDs, unadorned and one per line, which teammates in POSIX shells pipe into `xargs`. The `--max-items` flag caps the result set inside `ant`, so `head` plays no part.

```sh
ant beta:agents list --transform id -r --max-items 3
```

Third, know which `ant` version is installed before capturing failures. The method, URL and status of a failed request go to stderr. The error message depends on the version: releases before 2.17.0 put it on stdout, and 2.17.0 and later put it on stderr. A shared script that captures only stdout therefore sees the message on one machine and not on another.

Fourth, teammates sometimes demo an agent with a shell loop that opens `ant beta:sessions:events stream`, sends a message and prints replies. That loop is for exploring and demonstrating. Product code that must survive dropped connections, dedup against `events.list`, or respond to `agent.tool_use` and `agent.custom_tool_use` events is written with the SDK.